Writing the on-call runbook for a solar-installation estimator, an engineer needs one step: "show only certain kinds of entries from the agent's past activity." The backend is C#, on-call staff work in a terminal, and the example he started from is Python.

In Claude Managed Agents (beta), listing a session's past events takes a filter that returns only the event types you name. It is spelled differently in each environment:

| Environment | Filter name |
|---|---|
| Python | `types` |
| curl | `types[]` |
| CLI | `--type` |
| C# and Go | `Types` |

The Python SDK form is:

```python
events = client.beta.sessions.events.list(
    session.id,
    types=["agent.tool_use", "agent.tool_result"],
)
```

His runbook should therefore show `Types` for the C# backend, `--type` (singular) for the CLI, and `types[]` with its brackets for curl. The values are event type strings in `{domain}.{action}` form, such as `agent.tool_use`. Without the filter, the list returns the full event history.